**`total_cost_usd` across multiple result messages (Claude Agent SDK)**

`total_cost_usd` can appear more than once in a single Claude Agent SDK `query()` call, because a call can yield several result messages and each carries the call's running total. Read the last nonzero value. Success results and error results both include the field, but the final result of a session crash may carry it zeroed. In streaming input mode, `/clear`, `/reset`, and `/new` restart the total, so the last value then covers only the turns since the latest reset. The value is an estimate, not billing data.